**Decision guide: small customizations in the Claude C# SDK**

Several common needs look alike but use different parts of the C# SDK. Start from what has to change.

*Claude needs a new instruction in an ongoing conversation.* Put a `SystemMessageParam` in `Messages` and keep `System` at its earlier value. This is called a mid-conversation system message. It sits right after a user message, either last in the list or with an assistant turn after it. If the code uses the beta path, the type to reach for is `BetaSystemMessageParam`.

*All requests need a custom HTTP header.* Build the client from a `ClientOptions` object with `ExtraHeaders` filled in. The tempting shortcut `new AnthropicClient { ExtraHeaders = ... }` is rejected by the compiler.

```csharp
using System.Collections.Generic;
using Anthropic;
using Anthropic.Core;

AnthropicClient client = new(new ClientOptions
{
    ExtraHeaders = new Dictionary<string, string> { ["anthropic-workspace-id"] = "wrkspc_..." },
});
```

*An existing client is fine, but some requests need other headers.* Call `client.WithOptions(options => options with { ExtraHeaders = ... })` and send those requests through the returned copy. The first client keeps its settings.

*The application needs headers that the API sends back.* This is the reverse direction, and `ExtraHeaders` is not the tool for it. Write `client.WithRawResponse.Messages.Create(...)` to receive the HTTP response, read what you need from it, and then call `await response.Deserialize()` to get the normal `Message`.